A state program manager spends half his week visiting field offices. His agency is about to adopt Anthropic's federally authorized assistant, and he hopes to use it from his phone between stops and to pull in material from his agency's Microsoft tools.

He will get one of those two things. Claude for Government, Anthropic's FedRAMP High offering (FedRAMP certifies cloud services), includes connectors managed by administrators, Microsoft 365 among them, along with web search and skills. Because connectors are admin-managed, the Microsoft 365 link is something his administrators control. Anthropic states, however, that Claude for Government is not at full feature parity with Claude Enterprise; for example, it has no web-based experience and no mobile access. It runs in the Claude Desktop app, so he should plan to work from his computer rather than his phone or a browser.